A failed TLS handshake, a connection that is reset or refused, an unresolvable hostname, and a hostname resolving to a private address share one outcome in Claude Enterprise Inference hooks: no complete answer comes back from the AI security server. The cause isn't always yours, since network trouble at Anthropic can look identical. None of these failures moves the circuit breaker toward a trip. **Recent errors** on the settings page labels them `DlpWebhookTransportError`.